**Is there a way to ask about my company's Embat data from inside Claude?**

Yes. Embat has a plugin listed in the Claude marketplace at claude.com/marketplace/plugins/embat. Its tagline reads "Ask Embat about cash, debt, payments, and accounting," and those four areas summarize what it covers. The listing page has an "Add to Claude" button for adding the plugin. With it, you put questions to Embat, a treasury management system, from a conversation with Claude, and the listing says the answers come from your real numbers in Embat.